**Tool-result turns and text turns in a thinking loop**

A tool-result turn is a user message made up only of tool results, and in a Claude API tool-use loop with thinking it leaves the prompt cache valid. Behavior starts to depend on the model when a non-tool-result user block, such as a typed reply, joins the conversation. Claude Opus 4.5 and later Opus models, Claude Sonnet 4.6 and later Sonnet models, Claude Haiku 5.5, and all Claude Fable and Claude Mythos models keep the prior thinking blocks by default. Other models strip them at that point.